While tidying up access to a podcast-transcription project, a team lead tries to trim the member list to the four people who write code. Two names will not come off: the company's CTO and someone from finance.

The project is a Claude Platform workspace, and those two people are there because of their organization roles. Organization admins automatically receive Workspace Admin access to all workspaces, and organization billing members automatically receive Workspace Billing access to all workspaces. The CTO is an organization admin, and the finance colleague holds the organization billing role.

Organization admins and billing members cannot be removed from workspaces while they hold those organization roles. As long as the CTO remains an admin and the colleague remains a billing member, both stay in the transcription workspace.